Within Anthropic's Marketing plugin, the performance-report skill pairs each marketing funnel stage with problem signals and optimization levers, the things a team can change in response. At the Awareness stage, the signals are low impressions and low reach, and the levers are budget, targeting, channel mix and creative format. At the Interest stage, the signals are low click-through rate (CTR) and low engagement, and the levers are ad creative, headlines, content hooks and audience targeting.